A research lab's engineer, Tomás, hard-coded a fixed list of permissions into his MCP client. When an HTTP-based MCP server refuses a call and names a different permission, his client ignores it and logs in again with the same fixed list.

Under MCP authorization (specification version 2026-07-28), the server's answer decides. A challenge is the `WWW-Authenticate` header that the server returns, and the scopes in it are the permissions it demands. MCP clients MUST treat those scopes as authoritative for the current operation, because they are required to satisfy the request being made. If the header carries `scope="files:read"`, the client has to request `files:read`, whatever its own list says. When this happens during re-authorization, the client SHOULD also include the scopes it was granted earlier, so that other operations keep working.